An automated test pipeline for a weather-alert agent creates a fresh PostgreSQL database on every run and discards it afterward. The developer would rather not manage a secret for encrypting credentials in those short-lived databases.

A self-hosted Claude Managed Agents server normally doesn't start without `store.credentials_encryption_key`. Setting `store.allow_unencrypted_credentials` (`CMA_STORE__ALLOW_UNENCRYPTED_CREDENTIALS`, default `false`) to `true` lifts that requirement, and a server without the key stores credentials in the database in plain text.

```yaml
store:
  backend: postgres
  allow_unencrypted_credentials: true
```

Four cases still need the key, even with this setting on: the database has ever had a key, the deployment uses Docker Compose, `git.allowed_hostnames` is set, or OAuth credentials are stored without a secret manager. On Kubernetes, the Secret holding the server's keys must have a `CMA_STORE__CREDENTIALS_ENCRYPTION_KEY` entry, even an empty one.